**My Java loop exits whenever the Managed Agents session goes idle, since idle means finished. But sometimes the task isn't done. What's wrong?**

Idle does not always mean finished. In Claude Managed Agents, a session idle event carries a stop reason, and `requires_action` means the session is waiting on you. In that case keep streaming, and answer each paused tool call at that call's own event. Leave the loop only for idle events with some other stop reason. With the Anthropic Java SDK (beta namespace), where `stream` comes from `client.beta().sessions().events().streamStreaming(session.id())`:

```java
for (var event : stream) {
    // handle messages and answer paused tool calls here
    if (event.isSessionStatusIdle()
        && !event.asSessionStatusIdle().stopReason().isRequiresAction()) break;
}
```

This direct `for` iteration over the stream needs Java SDK 3.3.0 or later.